Where can a large set of Claude Messages API requests be submitted together and collected later? There are three places. One is the Claude API, another is Claude Platform on AWS, and the third is Claude Models on Google Cloud (Anthropic managed). Model coverage is identical across them, since each offers the capability for all models. The capability is batch processing, which Anthropic provides as the Message Batches API.